To change a stored key only while it is still at the version read earlier, a Claude Code mod (a plugin's code) reads the key from `$.store` along with its version and passes `ifVersion` to `set` or `delete`. Files follow the same compare-and-set pattern: the `version` comes from `$.fs.stat`, and `ifVersion` goes to `$.fs.write` or `$.fs.remove`. Both forms were added in Claude Code 2.1.333.